# How to get schema-shaped output from `claude -p`

Claude Code's non-interactive mode, `claude -p`, can return data that matches a JSON Schema, a standard way to describe the structure of JSON. Use it when a program needs typed fields instead of prose.

**Step 1: Pass both flags.** Combine `--output-format json` with `--json-schema` and the schema definition. This command asks for function names as an array of strings:

```bash
claude -p "Extract the main function names from auth.py" \
  --output-format json \
  --json-schema '{"type":"object","properties":{"functions":{"type":"array","items":{"type":"string"}}},"required":["functions"]}'
```

Replace `auth.py` with a file from your own project.

**Step 2: Fix the schema if it is rejected.** When the value isn't a valid JSON Schema, `claude` exits with `Error: --json-schema is not a valid JSON Schema`. The validator's diagnostic follows that message.

**Step 3: Read the right field.** The response includes metadata about the request, such as the session ID and usage. The data that follows your schema sits in the `structured_output` field.

**Step 4: Check that the field is there.** A run may finish without valid structured output, for example because Claude declined the request. The response then has no `structured_output` field at all, so your script should test for its presence before it uses the value.

**Step 5: Validate `format` constraints yourself.** A schema may use the `format` keyword, as in `"format": "email"`, and Claude Code accepts it without complaint. It treats the keyword as an annotation, though, and doesn't enforce it. If later code depends on a string really having that format, add the check to your own script.